A running turn and its commands on an SSH host can be cut short at the moment Claude Desktop launches and reaches that host. The app is able to end a Claude Code engine in an SSH remote session if the engine predates certain changes to managed configuration. The triggers are a host removed from `allowedEgressHosts`, more blocked in `disabledBuiltinTools`, a different `otlpEndpoint`, inference provider, or provider address, and telemetry, traces, or a category of content capture being turned off.